`{"city": str}` is how Python's `@tool` decorator in the Claude Agent SDK describes a tool's argument, and `{ city: z.string() }` is the zod form given to TypeScript's `tool()`. Claude Managed Agents (beta) expects JSON Schema, inside a custom entry in the agent's `tools` list:

```python
{
    "type": "custom",
    "name": "get_weather",
    "description": "Get the current weather for a city.",
    "input_schema": {
        "type": "object",
        "properties": {"city": {"type": "string"}},
        "required": ["city"],
    },
}
```